**The `type` and `cursor_position` actions**

`type` and `cursor_position` are two actions of the computer toolset in the Claude beta Messages API. `type`, whose input is `BetaComputerTypeInput`, types a string of text on the keyboard, taking the string from its `text` field. `cursor_position`, whose input is `BetaComputerCursorPositionInput`, gets the current (x, y) pixel coordinate of the cursor. An input for `type` looks like this:

```json
{"text": "Hello"}
```